Some latency changes to a Claude API workload fall outside caching and outside the sweep of model, effort and thinking. In a measured search on an eval, each of those remaining changes gets one measurement on its own. Next, several of them are turned on at once and run on the best configurations (the model, effort and thinking settings that did best in the sweep), not on all of them. A set of changes enabled together in this way is called a combination.